Tomás is building an account system for a climbing gym's booking site, and he isn't sure how much to say about what each member record should hold. Writing "store users" leaves lengths, defaults and allowed values open.

The sample user-management API prompt for Claude Code, in the appendix of Anthropic's guide "Scaling agentic coding across your organization", defines its data model one field at a time, each with a type and constraints. An enum here is a field limited to a fixed list of values.

```
// User entity should include:
{
  id: "UUID primary key",
  email: "unique, validated email address",
  password_hash: "bcrypt hashed password",
  first_name: "required string, 2-50 characters",
  last_name: "required string, 2-50 characters",
  role: "enum: 'user' | 'admin', default 'user'",
  status: "enum: 'active' | 'inactive' | 'suspended', default 'active'",
  email_verified: "boolean, default false",
  last_login: "timestamp, nullable",
  created_at: "timestamp, auto-generated",
  updated_at: "timestamp, auto-updated"
}
```

Tomás can copy the pattern: field name, type, limits, default, and whether the value may be empty.